The Early Reachability Audit in Anthropic's Claude Security plugin for Claude Code extends its scope to compile-time optional code, meaning code that only some builds include. The condition is that any shipped or supported build enables it. When it does, Claude includes the code and records the build variant in the same way that it records the configuration options a path requires.